The sentinel pattern in SEP-2243, the Model Context Protocol (MCP) proposal on HTTP headers for Streamable HTTP (created 2026-02-04, Final), is any string that starts with `=?base64?` and ends with `?=`. Those markers signal a Base64-encoded value in an `Mcp-Param-{Name}` header. To avoid ambiguity, clients MUST Base64-encode a tool argument that matches the pattern even when it is plain ASCII. The SEP shows the design as accepted, without later protocol changes. The argument `"=?base64?literal?="` is therefore sent like this:

```text
Mcp-Param-Val: =?base64?PT9iYXNlNjQ/bGl0ZXJhbD89?=
```